Two colleagues at the same company are each writing up a Model Context Protocol (MCP) community group. Amara is handling a working group and Jonas an interest group. Jonas is stuck on a few headings in the standard form that do not seem to suit his group, and Amara wonders whether she can skip the same ones.

The MCP group charter template answers this with a label. Sections marked **(WG only)** are required for working groups and optional for interest groups.

Jonas may leave those sections out of his charter or fill them in if he finds them useful. Amara must complete all of them. Both still start from the same file, `.github/CHARTER_TEMPLATE.mdx` in the `modelcontextprotocol/modelcontextprotocol` repository, because working groups and interest groups alike must follow that template.